**`claude_code_security_center_config_updated` (Compliance API activity)**

`claude_code_security_center_config_updated` is the Compliance API activity type for turning Claude Code Security Center scanning on or off for an organization. It is returned by `GET /v1/compliance/activities`. The boolean field `enabled` reports the resulting state, that is, whether Security Center is now enabled. A second field, `environment_id`, is optional and may be null; it identifies the environment used for security scanning.